# How to open and close a Claude artifact without a mouse

An artifact that you open from a Claude conversation appears in a panel beside the chat, with a header of buttons on top and the artifact below. These steps apply to every new artifact opened from a conversation, whether or not it was made from a template. If you plan to edit the artifact, work in Claude on the web or Claude Desktop.

Two terms matter here. Focus is the place your next key press goes, and most browsers outline it. Return is the key labeled Enter on Windows keyboards.

**Getting in**

1. Press Tab until focus lands on the artifact in the conversation.
2. Press Return. The artifact opens, and focus moves to the artifact panel.
3. Press Tab to step through the header's buttons.
4. Continue with Tab to enter the artifact itself. Shift+Tab brings you back from the artifact to the header.

**Getting out**

Each press of Escape takes you one step outward.

1. Any open menu, pop-up, or dialog closes first.
2. The next press leaves whatever you are working in, such as a text box on a slide or a comment box.
3. Further presses bring focus to the artifact panel, which stays open. A screen reader says "Artifact panel" followed by the artifact's title.
4. One more Escape closes the panel. Focus returns to the spot where you opened the artifact, or to the message box.

Step 4 depends on focus being on the panel itself. If focus is on a header button, Escape acts on that button and does not close the panel.